`Freeze()` appears in both WPF image patterns of the Zoom plugin's Video SDK Windows guide, part of Anthropic's knowledge-work-plugins repository. It is called on the `BitmapImage` produced by the PNG-stream conversion and on the `WriteableBitmap` in the direct-write alternative. Its job is to make the image thread-safe, so that a video frame can be passed across threads in WPF.

```csharp
bitmapImage.Freeze();  // Make thread-safe for WPF
```